# Annotated listing: a Python script for Claude Platform on AWS

```python
from anthropic import AnthropicAWS            # (1)

client = AnthropicAWS(                        # (2)
    aws_region="us-west-2",
    workspace_id="YOUR_WORKSPACE_ID",
)

message = client.messages.create(
    model="claude-opus-5-6",                  # (3)
    max_tokens=1024,
    messages=[{"role": "user", "content": "Hello!"}],
)
print(message)
```

**(1) The import.** `AnthropicAWS` is the Python SDK client for Claude Platform on AWS. The client is in beta.

**(2) The constructor.** Both arguments are optional. A bare `AnthropicAWS()` looks up `AWS_REGION` and `ANTHROPIC_AWS_WORKSPACE_ID` in the environment, and arguments passed here take priority over those variables. With no workspace ID from either place, the client raises an error. The same happens when it needs a region and has none. The equivalent options are `awsRegion` and `workspaceId` in TypeScript and PHP, and `AWSRegion` and `WorkspaceID` in Go.

**(3) The model.** This call uses Claude Opus 5.6. A customer with a Zero Data Retention (ZDR) arrangement checks that it covers this model before running the script. The field also accepts models from other families: Claude Fable as `claude-fable-5-2`, `claude-fable-5-1` or `claude-fable-5`; Claude Sonnet as `claude-sonnet-5-6`, `claude-sonnet-5-5`, `claude-sonnet-5` or `claude-sonnet-4-6`; and Claude Haiku as `claude-haiku-5-5` or `claude-haiku-4-5`.

**Later maintenance.** When a project should move to a newer Opus model, running `/claude-api migrate this project to the latest Claude Opus model` in Claude Code hands the migration to Claude Code.